A custom `base_url` on a Claude SDK client is a reason to leave `eager_input_streaming` out of the tool definitions. That field asks the Claude API to stream a tool's input fragments as they are generated, without buffering each parameter. A custom `base_url` may lead to a proxy or gateway in front of the API, and such an intermediary may reject the field. Keep it off until someone confirms that the upstream is the real Claude API. This holds whichever SDK language the client is written in.